**Q: I just took over maintaining our copy of the Agent SDK workshop repo. Can someone give me the whole checklist for adding a breakout, in order?**

A breakout in anthropics/agent-sdk-workshop, the workshop repo for the Python Claude Agent SDK, is an exercise where attendees assemble pre-built tools and sub-agents into an agent. Adding one takes six steps:

1. Copy `extend/_template/` to `02-breakouts/your-name/`.
2. Write mock data JSON matching the shapes in `freeform/data/README.md`.
3. Fill in `config.py` with a starting `TOOL_CATEGORIES`, `SUBAGENTS` and `SYSTEM_PROMPT`.
4. Design an edge case, meaning a scenario where the obvious move is wrong.
5. Write the README with the scenario, test prompts and "what to tinker with".
6. Add the breakout to the table in `02-breakouts/README.md`.

Adding a new tool category is a separate procedure, done in `02-breakouts/_shared/tool_library.py`.